**Q: My disk filled up once and I lost a Claude Code transcript with no notice. Does it warn about that these days?**

It does as of Claude Code 2.1.217, released July 21, 2026. That version added warnings for two situations in which transcripts had been lost silently. The first is when transcript writes are failing, for example because the disk is full. The second is when session saving is off due to an inherited environment variable. If you see the first warning, look at what is blocking the writes, such as disk space. For the second, check the environment variables that Claude Code inherited.